**Case comparison: four sessions and what risk detection does with each**

Take a self-hosted Claude Managed Agents server where email is set up and an administrator has turned on automatic pause, which lets risk detection pause an agent. No other role can turn it on. Four sessions have been flagged. What risk detection reports about them comes as findings. A finding is one risky act in the session, backed by transcript excerpts and labeled with a type of risk such as **Followed a prompt injection**. A recommended fix, with a link to the page where you make it, accompanies most findings but not every one.

| Session | Level | Created | Dismissed | In the email after the daily check | Counts toward automatic pause |
| --- | --- | --- | --- | --- | --- |
| A | High risk, newly found | 5 hours ago | No | Yes | Yes |
| B | High risk, newly found | 3 days ago | No | Yes | No |
| C | Medium risk | 2 hours ago | No | No | No |
| D | High risk | 8 hours ago | Yes | No | No |

Session B shows that age matters for pausing: only High risk sessions created in the last 24 hours count. Session C receives a flag and nothing more, since Medium risk sends no email.

Session D was cleared with **Dismiss session**, which only the `admin` role can use. The flag vanished for the whole workspace, the action can't be reversed, and the flag returns only if a later review flags the session again.

A daily check with new High risk sessions is one of two email triggers. The other is risk detection pausing an agent. Once that happens, only an administrator can resume the agent, just as when an administrator paused it. In other cases, anyone who can update an agent can pause and resume it.